### The 15-minute skip for plugin-provided stdio servers

For 15 minutes after a plugin's stdio Model Context Protocol (MCP) server fails its initial connection, fresh non-interactive Claude Code runs don't attempt that connection, so an immediate relaunch won't bring the server back. For other stdio servers, relaunching is the way to try again, since the original run just goes on without those tools. Agent SDK sessions likewise proceed without the tools, but your code must reconnect the server. The relaunch and the 15-minute skip apply to runs started with `claude -p`.